Picture three conflicting operator instructions in one Claude Messages API request to Claude Opus 5.6: the top-level `system` field says to reply in English, an entry after the fifth user turn says French, and an entry after the ninth says German. Turns following the last entry use German, because the most recent system instruction takes precedence. Those inserted entries are mid-conversation system messages, written with `"role": "system"` inside `messages`. They outrank earlier system messages, and they outrank the top-level `system` field for the turns that follow them.